**Our general counsel is wary. If I run a contract through the Commercial Counsel plugin from claude-for-legal, it gives me the final legal answer and we can skip lawyer review, right?**

No. The README for Anthropic's Commercial Counsel plugin says: "Every output is a draft for attorney review — cited, flagged, and gated — not a legal conclusion."

It describes a division of labor. The plugin reads the documents, applies the team's playbook (its positions on contract terms), finds the issues and drafts the memo. A lawyer then reviews the draft, verifies it and makes the decision. Attorney review is part of the intended workflow for every output the plugin produces.